**Q: Our admin switched Artifacts off for the whole organization. Will the artifact links I sent out earlier stop working? And can I still share new ones from chat?**

The old links are safe, but you can't share new ones. On 2026-08-25, Claude Desktop v1.37937.0 removed the ability to share chat artifacts for members of any organization whose admin has turned Artifacts off. That removal covered new sharing only: links that had already been shared keep working, so the people you sent them to can still open them. The change was tied to the admin's Artifacts setting and applied to members of organizations where that setting is off.